A retired actuary who solves contest problems for fun has split one into many cases, patched a hole, and found the same hole again in the revised version. He is tempted to add more cases and call it finished. The math-olympiad skill, in Anthropic's anthropics/claude-plugins-official repository, has two pieces of advice that fit. When the same gap appears twice, step back, because the case split may be obscuring a unified argument. In the skill's words, "Three lines sometimes does what twelve pages couldn't." And when no sound proof emerges, say "no confident solution", because the skill holds that being wrong and confident is worse than an honest abstention. Both points belong to the skill's list of "five things that change outcomes" for Claude when it solves competition problems.